Say a Claude Enterprise organization already has an organization skill called `account-research`, and a new plugin containing a skill of that name is uploaded with no marketplace specified. The Plugins API directs the upload to the library marketplace, creating that marketplace if this is its first use, and rejects the plugin because the skill names clash. Either giving the plugin's skill another name or removing the organization skill in claude.ai clears the way. `POST /v1/organizations/plugins` reports this case as `409` `skill_name_taken`.